# Review note: check the manifest of an exported plugin before pushing

**Context.** A teammate built a plugin (a package of skills, commands, and connectors) with **Create with Claude** in the Claude desktop app and wants it listed in Anthropic's plugin directory. His plan reads: "Get the folder from Claude, push it to GitHub, submit."

**What the plan gets right.** He intends to fetch the files from the same conversation that produced the plugin and then use the normal submission route. That is how a plugin created with Claude reaches the directory.

**What the plan omits.** The procedure has three steps, and his version skips the middle one. First you ask Claude for the plugin as a folder. Second you check the manifest and README. Third you push the folder to a public GitHub repository and submit it.

**Why the middle step matters.** The manifest, `plugin.json`, can't be assumed to be finished when it comes out of the zip. Claude leaves placeholders that the author must fill in, and the author's name is one example. The file may also include fields that the plugin manifest doesn't use. Unzipping the folder and comparing `plugin.json` with Anthropic's manifest documentation is how to find both.

**Requested changes.**

1. Unzip the export and compare `plugin.json` with the documented manifest.
2. Fill in every placeholder.
3. Read the `README.md`.
4. If Claude Code is installed, run `claude plugin validate` on the folder to check the plugin locally.
5. State in the plan that the repository is public, and push only after the items above are done.